**Q: My teammate says libyuv is the quickest way to turn Zoom's YUV video frames into something displayable on Linux, since it uses SIMD. True?**

Not according to the Zoom plugin's Linux Video SDK guide in Anthropic's knowledge-work-plugins repository. Of the four conversion methods it compares, libyuv is outranked by two:

| Method | Performance | Complexity |
|---|---|---|
| Manual CPU | Slowest | Simple |
| libyuv (SIMD) | Fast | Simple |
| SDL2 YUV texture | Very Fast | Simple |
| OpenGL shader | Fastest | Complex |

So libyuv beats a hand-written CPU conversion, but an SDL2 YUV texture is rated faster while staying simple, and SDL2 accepts YUV textures natively, with no RGB conversion in your code. An OpenGL shader, which converts YUV to RGB on the GPU, is the fastest and the only method the guide marks as complex.